"Prep the vendor negotiation" is a Claude Academy use case in the Operations category that takes about 10 minutes in Claude Cowork. It starts from a signed vendor contract and the vendor's renewal proposal. From those documents, Cowork produces talking points, an account of the buyer's leverage, and a redline summary, meaning a comparison of what changed between the two versions. The output is meant to be taken into the renewal call.